Priya builds a booking site for a small yoga studio on her own. She writes most of it in Claude Code, and with no teammates to look over her work, she wants an automated reviewer that sits in the same place where she writes code.

CodeRabbit fits that need. It is a plugin listed in the Claude marketplace, described there as "AI-powered code review in Claude Code, powered by CodeRabbit." Because the plugin brings the review directly into Claude Code, Priya can request one from her usual session. She first installs and authenticates the CodeRabbit CLI, the command-line tool that the plugin requires. After that, she runs this command to have her changes reviewed:

```
/coderabbit:review
```